Elicit, a plugin on the Claude marketplace, supports three kinds of work with scientific literature, all of them done programmatically. Users can search for relevant papers by writing queries in natural language. They can create structured reports that extract data from papers and synthesize it across them. They can also retrieve the detailed results of those reports.